**`claude_code_key_creator_not_member` and `organization_on_hold`**

`claude_code_key_creator_not_member` and `organization_on_hold` are the two error codes that the beta API reference lists for the Claude API's Delete a Message Batch endpoint, `DELETE /v1/messages/batches/{message_batch_id}`. Each arrives with HTTP status 400. The code appears in the response body as the value of `error.details.error_code`. These two are not the only possible failures, since any method can also return the general HTTP errors.